Bringing more people into a Claude Enterprise organization by hand involves buying seats and then inviting users. An invitation needs the person's email address and a role, which is User, Admin or Owner; it is sent through "Add member" for one person or "Bulk add" for several. Extra seats are charged on a prorated basis and are purchased by a Primary Owner or Owner, who selects the pencil icon under Seats, types the new counts and confirms with "Upgrade."